**Should I always spell out the authorization and token endpoints for a managed MCP server? I'm configuring Claude Desktop on 3P and assumed being explicit is safer.**

No. In a `managedMcpServers` entry that uses "Bring your own client" OAuth (`oauth.mode` `byo`, on an `http` or `sse` server), `oauth.authorizationUrl` and `oauth.tokenUrl` exist only for identity providers that don't serve a `.well-known` discovery document. If yours serves one, leave both out.

When discovery is missing, two rules apply. The two URLs must be set as a pair, and the entry also needs `oauth.clientId`, the client ID from your identity provider's app registration.

```json
{
  "oauth": {
    "clientId": "<client-id>",
    "authorizationUrl": "https://idp.example.com/authorize",
    "tokenUrl": "https://idp.example.com/token"
  }
}
```